The `rbac_group_id` filter on the Claude API's beta Get Skill Usage endpoint, `GET /v1/organizations/analytics/skills` (Claude Enterprise plan, `read:analytics` scope), accepts two forms of id. One is the tagged id, `rbac_group_...`, as emitted in responses and by the spend-limits API, and the other is a bare group UUID. The filter matches users who held the group at any point during each covered UTC day, a rule called time-of-usage attribution.

```http
GET /v1/organizations/analytics/skills?filter[]=rbac_group_id:{id}
```